**Malformed events versus unrelated rows in a verification file**

A file of held events can include activity types unrelated to Access Transparency, and those rows are skipped rather than failed. Malformed events are another matter. With a duplicated field name, a non-string value in a documented field, an absent `type`, or an unrecognized variant of an Access Transparency type, the event's log entry (leaf) in the transparency log (beta) cannot be reconstructed. Anthropic's `axt-verify` answers an unrebuildable leaf with exit status `1`, and the skipping of unrelated rows is behavior of its `events FILE` command.